**Q: What should my prompt say when I ask Claude for a clinical trial protocol?**

Name three things: the drug, the condition and your planned primary endpoint. A prompt that uses the sample Clinical Trial Protocol skill can look like this:

```
Use the Clinical Trial Protocol skill to draft a Phase 2 protocol for [drug] in [condition] from the attached files. Follow our template and save the draft as a Word document.

Our planned primary endpoint is [endpoint].
```

Replace the bracketed placeholders with your own drug, condition and endpoint. The prompt refers to attached files and a template, so attach your internal documents and data on the drug (without personal health information) and add the protocol template as a Markdown (.md) file. Have your experts review whatever Claude drafts.